# How to Write an Algorithmic Philosophy Under the algorithmic-art Skill

The algorithmic-art skill in Anthropic's anthropics/skills repository has Claude write an algorithmic philosophy, meaning a computational aesthetic movement described in prose, before any p5.js code. These are the steps it gives Claude.

1. **Start from the user's input.** Take it into account and use it as a foundation, but do not let it constrain creative freedom. The philosophy will later become p5.js sketches that are 90% algorithmic generation and 10% essential parameters.

2. **Name the movement in 1-2 words.** The skill's sample names are "Organic Turbulence", "Quantum Harmonics" and "Emergent Stillness".

3. **Write 4-6 paragraphs.** They should be concise but complete.

4. **Show how the philosophy manifests.** The skill lists five angles:
   - computational processes and mathematical relationships
   - noise functions and randomness patterns
   - particle behaviors and field dynamics
   - temporal evolution and system states
   - parametric variation and emergent complexity

   The text must emphasize algorithmic expression, emergent behavior, computational beauty and seeded variation.

5. **Avoid redundancy.** Mention each algorithmic aspect once, and return to it only to add new depth.

6. **Emphasize craftsmanship repeatedly.** State multiple times that the final algorithm should appear to have taken countless hours, to have been refined with care, and to come from someone at the absolute top of their field. Suggested phrases are "meticulously crafted algorithm," "the product of deep computational expertise," "painstaking optimization" and "master-level implementation."

7. **Leave creative space.** Be specific about the algorithmic direction, yet concise enough that the next Claude, which writes the code, has room for interpretive implementation choices.

Steps 5, 6 and 7 are the three items that the skill labels critical guidelines.